**Reports and logs in the Claude Code Migration Kit**

Anthropic's Claude Code Migration Kit assigns fixed places to its reports and logs. The Step 2 stress-test report goes in `migration/stress-test/`. The cost log is `migration/cost-log.tsv`, to which every prompt writes one line per gate, a gate being a sign-off point that ends a phase. The deviation log is a section of `migration/RULEBOOK.md`, written at gates. According to the kit's CLAUDE.md, if the migration artifact paths don't exist yet, the migration hasn't started, so Claude should run `prompts/00-feasibility.md` first and stop at its verdict.